Aisha, a test engineer, moves between her desk, a meeting room and the device lab all day. She has Claude Code working through a large job with subagents, and she keeps jotting follow-up instructions in a notes app to paste into the terminal later.

With Claude Code Remote Control, she can send those instructions right away. The feature connects claude.ai/code or the Claude app for iOS and Android to the session running on her machine. The conversation stays in sync across all connected devices, and so does the progress of subagents and dynamic workflows.

She can send one message from the terminal, the next from a browser in the meeting room, and another from her phone in the lab, using them interchangeably. Claude runs locally throughout, so her desk computer has to stay on and the `claude` process has to keep running.